**Decided normalization rules in `data-consolidate`**

The `data-consolidate` skill in Anthropic's Claude for Manufacturing plugin proposes normalization rules, which let differently spelled keys join, and it does not reopen a rule once decided. A rule already on the approved list shows as **APPROVED** and is never asked again. A rejected rule leaves its records unmatched and is not re-proposed. When no decision is pending, Claude is told to say so in one line and to lead with the real next action.